`linear_route_sig`, the route signature in the session metadata of the Linear × Claude Managed Agents bridge quickstart, is single-use. A signed session can still receive another message from anyone with credentials for the Anthropic workspace, and its next idle would post their text into the Linear issue. So the bridge deletes `linear_route_sig` from the metadata once it has delivered the reply or decided it never will, and later idles are refused. A retryable failure leaves the signature in place so that the retry can still verify.